**Minimal Python for storing history in a Claude async tool loop?**

Two helpers and one dict are enough when you call the Messages API directly with the `anthropic` Python SDK. `last_results` maps each `tool_use_id` to its newest result since the last stored response.

```python
from anthropic.types import ContentBlock, MessageParam, ToolResultBlockParam

messages: list[MessageParam] = [
    {
        "role": "user",
        "content": "Run the tests of the api package and tell me what failed.",
    }
]
last_results: dict[str, ToolResultBlockParam] = {}


def add_response(content: list[ContentBlock]) -> None:
    if content:
        messages.append({"role": "assistant", "content": content})
        last_results.clear()


def add_results(results: list[ToolResultBlockParam]) -> None:
    if last_results:
        messages.pop()
    for result in results:
        last_results[result["tool_use_id"]] = result
    messages.append({"role": "user", "content": list(last_results.values())})
```

`add_response` skips empty content, and it clears the dict only after appending an assistant message. A non-empty dict therefore means that the results message is still last. In that case `add_results` pops it, updates the dict, and appends the rebuilt `user` message.